**No built-in port, certificate path or route table on a tunnel proxy**

The operator must supply where the proxy listens, which TLS certificate and private key files it serves with, and which upstream URL each hostname maps to. MCP tunnels on Claude Platform (research preview) assume nothing for these. The address and port go in `listen_addr`, the certificate path in `tls.cert_file`, the private key path in `tls.key_file`, and the mapping in `routes`; all four are required proxy configuration fields.